`actor.user_id` is the Compliance API Activity Feed field on which to key an allowlist of people who manage Security posture attestations. A SIEM (security information and event management) rule compares it with your own list, as in `actor.user_id IN allowed_user_ids`. Do not key the list on `actor.email_address`, which holds the address the person had when the activity was recorded.